**Turning off Claude Code's AWS credential cache**

*Q: Does Claude Code look up my AWS credentials fresh for each call, or hold on to them? I'd like it to re-resolve them every time.*

A: Claude Code keeps an in-process cache of the credentials it resolves from the AWS default credential provider chain. To switch that cache off, set `CLAUDE_CODE_SKIP_AWS_CRED_CACHE` to `1`:

```bash
export CLAUDE_CODE_SKIP_AWS_CRED_CACHE=1
claude
```

Claude Code then resolves the provider chain on every API request. Consider the side effect if your AWS profile is backed by SSO: without the cache, that profile requests credentials from IAM Identity Center on every single request. Leave the variable unset if you want to keep the cache.